A survey methodology counts as fair when its structure makes an unfavorable response just as easy to give as a favorable one, and an adviser needs a reasonable basis for believing that of a rating it advertises. The adviser must further disclose who provided the rating, its date and period, and whether compensation was paid in connection with obtaining or using it. Anthropic's Claude for Financial Advisors plugin lists these as the third-party ratings check in its SEC compliance checklist, which covers the rules as of July 2026.